**Q: We route srt traffic through our own HTTP proxy. `registerCommandNetworkLists` returns without error, so the extra hosts are in effect, right?**

They are not. While `network.httpProxyPort` names an external proxy, no per-command network allow list applies in Anthropic Sandbox Runtime (srt). A per-command list is matched through an id carried in the proxy username, and the wrap gives an external proxy no username, so no connection carries an id.

A successful call proves nothing in this setup. `registerCommandNetworkLists` still succeeds, and it says so in one line under `SRT_DEBUG`. Every connection is then decided as if no list existed.